Meera Sundaresan, a solutions architect at a regional telecom operator, is drawing a diagram of how requests would travel if her company ran Claude in its own data center. She has two blanks to fill: which service delivers the model, and where the computation physically happens.

Claude via AWS AI Factories, which Anthropic announced as available on Dec 2, 2026 in approved geographies, answers both. Claude is served through Amazon Bedrock inside the AWS AI Factory, a dedicated deployment that AWS builds and operates in the customer's data center. Inference, the step in which the model processes an input and produces an output, runs entirely on AI infrastructure in that same data center. Because inference happens there, inputs and outputs stay on premises. Meera can label the serving layer Amazon Bedrock and draw the inference inside her company's building.